An airline catering company manages its clusters from Git, and its engineer is unsure what to do with the app definition that deployed a now-breached connection to Claude. Leaving it in place seems harmless.

It isn't harmless when the definition is abandoned. After a compromise of an MCP tunnel in Claude Enterprise, an Argo CD Application that won't be reused has to be deleted, because automated sync brings the Deployment back. That deletion happens before the stored credentials are removed.

If the engineer reuses the Application for the replacement tunnel, it keeps its name, which is safe because its tunnel stack is stopped. The new `tunnel.id`, `tunnel.domain` and `tunnel.connectTokenSecret` values are changed in the Application itself. Helm values aren't reused when the old tunnel's banner said "This is a beta tunnel."